**Keeping an edited plan across synthetic test cases**

After you edit the plan Claude wrote for generating test values, later generations should not replace your version. In the Claude Cookbook notebook "Generate synthetic test data for your prompt template" (Python SDK, `claude-sonnet-5-5`), the plan lives in the variable `planning_text` and survives repeated runs of the parsing cell. Even if a new response contains a `<planning>` block, the code ignores it whenever `planning_text` already has content. Only an empty `planning_text` gets filled from the response. The line responsible is `if planning_match and not planning_text:`.

```python
planning_match = re.search(r"<planning>(.*?)</planning>", result, re.DOTALL)
if planning_match and not planning_text:
    planning_text = "<planning>\n" + planning_match.group(1).strip() + "\n</planning>"
```